`chown` is part of the fix when a self-hosted Claude Managed Agents (beta) worker logs both `cannot create the memory store's folder` and `the worker host must make this mount path writable`. The pair means the user the worker runs as can't create directories under `/mnt/memory`. Create `/mnt/memory`, then `chown` it to that user. On macOS, follow the separate macOS host preparation procedure instead of these steps.